**`API_IP`, `DNS_IP`, and `UPSTREAM` in `egress-check.sh`**

`API_IP`, `DNS_IP`, and `UPSTREAM` give the egress check script three addresses to probe from a self-hosted Claude Code runner that uses the self-hosted Agent Proxy (public beta).

```bash
API_IP='<api-ip>'
DNS_IP='<resolver-ip>'
UPSTREAM='<internal-upstream-ip> 443'
```

`API_IP` holds the address of the Anthropic API, which you look up on another machine. `DNS_IP` is the cluster's DNS service, or the upstream resolver on a VM. `UPSTREAM` takes an IPv4 address and a port, separated by a space, for an internal host that your sessions call.